If a Claude Managed Agents client hangs while waiting for a new session to move from `idle` to `running`, the likely cause is how the session was created. A session seeded with one or more events at creation is born in `running`, since the create call itself launches the agent loop, and no such transition precedes the work. The field responsible is `initial_events`. When it is non-empty, read `status` from the object that the create call returns.